meeting-ai-record-meeting, a skill in the Meeting.ai plugin from the Claude marketplace, is used when a user wants Meeting.ai to record, join, or take notes for an online meeting. The platforms its description names are Zoom, Google Meet, and Microsoft Teams. It also covers transcribing a recording, checking whether a recording is done, and stopping a recording.